Each run of an agent is a new session in the Claude Managed Agents beta, so a support agent that should recall last week's findings needs storage that outlasts a single session. That storage is a memory store, which you attach by adding a `memory_store` resource to the session. Besides persistence, memory stores offer versions, preconditions and redaction.